An online sticker shop outsources printing to partners whose order sites have no API. Its TypeScript agent must send each customer's artwork file along with the order form.

The browser toolset in the TypeScript SDK (beta) has a `file_upload` member for this, off by default. The shop's driver class, `MyBrowser`, has to implement it, and the constructor options switch it on:

```typescript
import { BetaNodeFilePolicy } from "@anthropic-ai/sdk/helpers/beta/toolsets/node";

const browser = new MyBrowser(backend, {
  configs: { file_upload: { enabled: true } },
  confirm: makeConfirm(),
  urlPolicy,
  filePolicy: new BetaNodeFilePolicy({
    uploadRoots: ["/task/uploads"],
    downloadDir: "/task/downloads",
    exposeDownloadPaths: false
  })
});
```

A `confirm` callable is required for `file_upload`. Here the shop's own `makeConfirm()` builds it, and it returns `true` to run a call or `false` to refuse it. `urlPolicy` is the shop's function for approving `navigate` URLs. `/task/uploads` should hold only the current order's artwork. `BetaNodeFilePolicy` checks paths where the SDK process runs, so it doesn't protect a remote browser.